Nothing was deployed to a campground booking assistant all week, yet its pods can no longer trade their Kubernetes tokens for Claude API access, and the cause is reported as a signature error. The platform team mentions that the cluster now signs service account tokens with a new key.

The assistant uses Workload Identity Federation (WIF) with a federation issuer in `inline` mode, meaning the cluster's key set (JWKS) was pasted into the issuer by hand. That copy is now stale, and exchanges will go on failing until the new keys are pushed. Fetch them from inside the cluster:

```bash
kubectl get --raw /openid/v1/jwks
```

Update the issuer's `jwks` with the contents of the returned `keys` array. Signing key rotation is uncommon and typically happens only during cluster upgrades, but with `inline` keys the update falls to the developer.